**Instructions for Claude** and skills differ in scope in unified Claude, the experience that joins chat and Claude Cowork in one conversation. **Instructions for Claude** holds preferences meant for every conversation, with tone as a typical example. A skill, which is a written set of steps for how you want a task done, covers one kind of task, such as formatting a weekly report, and Claude follows it when that task comes up. Choose between them by asking whether the guidance is general or task-specific.